"I updated to the newest release, so why is the new capability not there?" For Python code that calls the Claude API, the likely answer is that the environment running the code has not actually switched to the new release and still uses an older one. The Anthropic Python SDK lets you verify this with `print(anthropic.__version__)`, run after `import anthropic`, which reports the version in use at runtime.